Browsing her agent's storage bucket, data engineer Wanjiru wants to find what the helper agents did, separately from the main conversation. She also needs to decide how her adapter should name stored objects.

In the Claude Agent SDK, a `SessionStore` adapter receives a `SessionKey` with every `append` and `load` call. The TypeScript key has `projectKey`, `sessionId` and an optional `subpath`; the Python fields are `project_key`, `session_id` and `subpath`. The SDK mirrors subagent transcripts to the store under `subpath: "subagents/agent-<id>"`:

```typescript
const key: SessionKey = {
  projectKey,
  sessionId,
  subpath: `subagents/agent-${agentId}`,
};
```

In this example `agentId` stands for the subagent's ID. Wanjiru can recognize subagent transcripts by that subpath pattern, and her adapter should include `subpath` in its storage names so that each subagent's entries stay apart from the main transcript.